**Agent lists: two updates, in order**

An agent list in Claude Managed Agents (beta), the set of other agents that one agent lists, keeps referencing the old version of a listed agent after that agent is updated. When a listed agent's model is retiring, make two updates in sequence. First, update the listed agent to the new model. Second, update the agent that does the listing so that its list references the new version. If the listed version's model is retired, creating a session with the listing agent returns a 400 error.